**Q: Is there an API call to look up a single Slack channel that we've set up for Claude Tag? I just want to see how it's configured.**

Yes. The Claude API has a beta organization endpoint called Get Slack Channel:

```
GET /v1/organizations/claude_tag/slack_channels/{id}
```

You put the channel's identifier, which starts with `slch_`, in place of `{id}`. The call returns that one channel together with its settings. By default you see the settings the channel stores itself. Add `include_inherited=true` to the query string if you want the settings that apply once the levels above the channel are counted. The endpoint is in beta, and Anthropic's example request sends the header `anthropic-beta: experimental-claude-tag-2026-10-21`.